Both the Claude API and cloud platforms have Anthropic's improvement to time estimates switched on, according to the claude.com changelog entry of December 21, 2026. What is enabled in those places is a short system prompt note about writing speed, meant to make a model's estimate of the duration of its own work more realistic. The note applies to Claude Opus 5.6 and Claude Sonnet 5.6.